**Does the Claude Academy course for K-12 teachers say anything about telling people I used AI?**

It raises the issue as a question for you to answer. The "End-to-end 4D workflow" exercise in AI Fluency for K-12 Educators, which applies Delegation, Description, Discernment, and Diligence to a real task, ends its Part II notes with two checks on the AI-assisted result. The first is whether you would put your name on the final output. The second is whether you need to be transparent with anyone about how it was produced. You record your answers in the notes you keep while running the workflow.